Replit's AI agent, powered by Claude, has grown the platform's audience to more than 50 million people, according to the headline figures in Anthropic's Replit case study, which describes them as users building applications without coding skills. The case study is not consistent on this number. Where it describes outcomes, it says Replit's natural-language platform serves more than 40 million users, while the headline and summary list say 50 million+.